**Translating a familiar Claude API path into a Google Cloud address**

You already know an endpoint's path from the Claude API, and you need its address on Claude Models on Google Cloud (Anthropic managed). Drop `https://api.anthropic.com`, keep the path as written, and put the project-scoped base URL in front of it. For project `my-project-id` and workspace `wrkspc_01AbCdEf23GhIj`, the Messages API ends up here:

```text
https://claude.googleapis.com/v1/projects/my-project-id/locations/global/workspaces/wrkspc_01AbCdEf23GhIj/invoke/v1/messages
```

The join always happens directly after `/invoke`.